**Redirecting Claude Code without canceling its work**

You may notice something to fix while Claude Code is busy, yet want the current tool calls to complete. In that case there is no need to interrupt. Claude can pick up new guidance once its running tool calls are done, still inside the same turn, and change course ahead of the next step. To deliver that guidance, write the correction and submit it with `Enter`. It appears in the conversation marked as queued.